A new associate on a product legal team opens the morning post about upcoming releases and asks how to read it. The post is the "Launch radar" digest from the launch-watcher agent in Anthropic's claude-for-legal product-legal plugin, and it has three groups.

"Likely needs review" lists tickets with their ship date and the reason: a matched calibration pattern, an AI flag, or a privacy keyword where a PIA is likely required. One template line reads:

```
• [TICKET-789] [Title] — ships [date] — mentions [privacy keyword] — PIA likely required
```

"Already reviewed (FYI)" gives a count of tickets in the window with legal sign-off. "On the calendar but looks fine" gives a count of UI, infra or copy changes with no legal trigger. On a day when nothing needs review, the agent gives a short all-clear.